**Anthropic SDK for Rust 0.2.0: Bedrock caller types and analytics fields**

Version 0.2.0 of the Anthropic SDK for Rust, released on 2026-12-16, added IAM user and root user caller types for Amazon Bedrock. It extended two analytics areas as well. The analytics users report gained each user's tagged request count, and organization plugin analytics gained plugin IDs.